**Design note: routes for a read-only Claude Platform dashboard**

An internal dashboard shows the team's uploaded files, skills and agent memory history, and it should never change anything. Its proxy allows requests by method and path, so each API has to be split into reads and writes.

*Files API.* Five operations live under `/v1/files`: UploadFile, ListFiles, GetFile, DownloadFile and DeleteFile. A rule on the path alone is not enough, because `/v1/files` lists files on `GET` and uploads one on `POST`. The proxy passes `GET` and refuses `POST` and `DELETE`.

*Skills API.* There are four reads to allow:

| Path (`GET`) | Operation |
| --- | --- |
| `/v1/skills` | ListSkills |
| `/v1/skills/{skill_id}` | GetSkill, a skill's details |
| `/v1/skills/{skill_id}/versions` | ListVersions |
| `/v1/skills/{skill_id}/versions/{version}` | GetVersion |

*Memory versions in Claude Managed Agents.* These immutable snapshots of memory store changes serve auditing and rollback, which makes them the data for a history panel. Under `/v1/memory_stores/{memory_store_id}/memory_versions`, ListMemoryVersions and GetMemoryVersion are both `GET` and are allowed. The third operation, RedactMemoryVersion, is blocked. It is a `POST` to `/v1/memory_stores/{memory_store_id}/memory_versions/{version_id}/redact` that removes a snapshot's text. A version redacted by some other tool keeps its actor and timestamps, so the panel can still display who changed the memory and when.

*Headers.* Every request carries `anthropic-version` and an API key. The Files and Skills APIs are out of beta and need no beta header, while memory store routes need `anthropic-beta: agent-memory-2026-07-22`.